Two colleagues at a logistics firm compare notes. Yusuf's Mac lets one Claude Code terminal pass findings to another, while Beatriz's Windows laptop, on the same v2.1.230 release, does not. She wonders whether Windows is supported at all.

It is. Cross-session messaging, in which Claude delivers a text message from one Claude Code session to another, is available on macOS, Windows and Linux, including Linux inside WSL 2. The minimum version differs by platform:

- **macOS, Linux and WSL 2**: Claude Code v2.1.224 or later.
- **Native Windows**: Claude Code v2.1.234 or later.

Beatriz runs `claude --version`, sees that she is below v2.1.234, and updates. Availability also depends on provider and configuration; on Amazon Bedrock, for example, same-machine messaging needs v2.1.248 or later.